**Agent feedback on the name "calculator" and its `expression` parameter**

The `calculator` tool in the Claude Cookbook "Tool evaluation" notebook (Python, September 10, 2025, agent loop set to `claude-sonnet-4-6`) takes a parameter called `expression`, the calculation to evaluate. In the sample report, the agent rated these two parts differently. Across tasks it consistently called the name "calculator" clear and descriptive. It criticized `expression` because nothing documented which syntax, operations and functions the parameter supports.